**Q: When I kick off a Claude Code cloud session from my phone, who checks the actions in auto mode? Is it different for scheduled runs?**

A cloud session in an Anthropic-hosted environment asks the server to review auto mode's actions, whatever your plan, when you start it from the web, the mobile app, or the desktop app with **Cloud** selected. This is server-side classifier review: the check happens as part of the session's model requests instead of through Claude Code's own classifier requests, and where the server reviews the actions, its verdicts decide them.

Scheduled runs differ in timing. Sessions started by a cloud scheduled task ask the server as Anthropic rolls that out, so a scheduled session may not be asking yet.